# Decision guide: a `self` entry or a separately defined subagent for web work

In a Claude Managed Agents multiagent session (beta, header `managed-agents-2026-04-01`), the `predefined_agents` list of `subagents` can hold a `{"type": "self"}` entry or an agent with its own definition. The choice affects how `web_search` and `web_fetch` are configured. Below, "session's agent" means the agent that the session runs.

**The helper should always match the session's agent.** Use `{"type": "self"}`. It carries no web settings and follows whatever the session's agent currently has.

**The helper must avoid a few extra sites.** Define an agent with `blocked_domains`. Block lists accumulate across agents, and the helper stays inside the `allowed_domains` of the session's agent, minus the hosts that it blocks.

**The helper needs a different content cap or search locale.** Define an agent that sets `max_content_tokens` (the cap on fetched page content in context, for `web_fetch`) or `user_location` (search localization, for `web_search`). These values are never merged. A thread takes its own value when one is set, then the calling agent's value, then the current configuration of the session's agent.

**The helper needs a site that the session's agent does not permit.** Neither option provides it. A listed agent's lists can only narrow access, so the change belongs on the session's agent.

**The helper's own lists may need edits during the session.** A separately defined agent is a poor fit. Its `allowed_domains` and `blocked_domains` stay as its definition had them at session creation, and updating the session's tools leaves them alone. A `self` entry picks up such an update.